An instructional designer at an online language school has been handed the video side of a new course. He doesn't yet know whether his problem is about converting files, streaming them or measuring who watches, and he can't tell which tool to start with.

In the Bitmovin plugin for Claude, the skill named `bitmovin` is the entry point for broad questions like his. It is the hub skill for Bitmovin video infrastructure. Its description says to use it when the user mentions Bitmovin or asks about topics such as video playback, encoding, transcoding, streaming, player integration or video analytics. That range spans all three of the designer's guesses, so he can describe the problem in general terms, for example by asking about transcoding and playback for his lesson videos with Bitmovin.